# Symptom list: Claude in Chrome conversations missing from an export

Claude in Chrome is a browser extension for talking to Claude in a side panel. When a Claude Enterprise organization's Compliance API export lacks some of its conversations, check these four causes.

**Only `claude_in_chrome` sessions were collected.** That `product_surface` value belongs to local sessions, which run on the user's machine in the classic side panel or from a scheduled shortcut (a saved prompt that runs on a schedule). The side panel can also run a Cowork session in the cloud, returned by the remote session endpoints as `cowork_remote`, or a chat in the unified Claude experience, returned by the chat endpoints. An organization can have several kinds, so export all three.

**Remote sessions or chats were filtered or merged.** Neither has a field that marks it as a Claude in Chrome conversation, so retrieve every `cowork_remote` session and every chat. Deduplication also loses data: a chat can continue in a remote session, and each may contain something the other lacks.

**The export ran too late.** Retention can remove conversations before an export reaches them, and message content is no longer returned once a user deletes a remote session or a chat. Run the export on a regular schedule.

**The local session was never captured.** Capture does not happen while the organization has HIPAA readiness enabled or while zero data retention (ZDR) applies to those sessions. User deletion does not explain a missing local session, because a captured one remains after the user deletes the conversation or the shortcut that started it.